**Restarting Claude Desktop after a configuration change**

`claude_desktop_config.json` is the file in which Claude Desktop's local Model Context Protocol (MCP) servers are configured, and saving it is not the last step of setup. After the file is saved, Claude Desktop has to be quit completely and then restarted. The restart is what makes the application load the new configuration and start the MCP server, such as the Filesystem Server.